**My Workspace member listing from the Claude API includes a `first_id` field. What is it for, and can I count on it always being a string?**

`first_id` holds the first ID in the response's `data` list, the array of members on the current page. Its purpose is backward paging: send it as the `before_id` query parameter on your next call to `GET /v1/organizations/workspaces/{workspace_id}/members`, and List Workspace Members returns the previous page. As for the type, don't assume a string. The field is typed as string or null, so your code should check for `null` before reusing it as a cursor. The endpoint belongs to the Claude API's beta organization endpoints.